**Submitting to Anthropic's directory**

Anthropic's directory accepts submissions of connectors and plugins for review from anyone on a paid Claude plan. You don't have to apply to a partner program first. On Team and Enterprise plans, an Owner is the one who submits. A connector gives Claude access to a tool or data source, and a plugin packages skills, connectors, commands, and agents as one install.